Event planners use an assistant that checks venue calendars, caterer menus, and hotel blocks through tools. The interface prints only the model's text. Since the switch to Claude Fable 5.2, a planner sometimes submits a request and sees no opening sentence, then a long blank stretch, and finally the complete proposal.

The integration isn't broken. Claude Fable 5.2 can work through a lengthy series of tool calls while writing little text meant for the user. It might also issue the very first tool call without announcing its plan. This difference shows up with no code change, so it deserves a check when prompts are carried over. The developer should stop assuming narration will accompany each step, and plan how users are kept informed during long turns, for example by showing tool activity in the interface.